Claude Sonnet 3.5 had two model IDs, `claude-3-5-sonnet-20240620` and `claude-3-5-sonnet-20241022`, and both are retired on Anthropic-operated platforms such as the Claude API. Anthropic deprecated the two on August 13, 2025 and retired them on October 28, 2025. Requests to either ID fail there. The recommended replacement is the same for both: `claude-sonnet-5-5`.